After a team starts sending requests to a Claude deployment in Microsoft Foundry, the resulting costs are managed from the Azure subscription, and payment for the usage flows through the Azure Marketplace. A finance colleague reviewing those charges needs to know the unit in which Claude usage on Foundry is billed, whether the deployment is Global Standard or US Data Zone Standard. That unit is the Claude Consumption Unit.